Last week the maintainer of a veterinary-clinic scheduling assistant gave its reminder-writing helper a new tool and a better prompt. The coordinating agent still produces reminders exactly as before, and she suspects a caching bug.

Nothing is broken. In Claude Managed Agents (beta, header `managed-agents-2026-04-01`), an agent's configuration is snapshotted at the moment it is created or updated. That snapshot includes `subagents.predefined_agents`, the list of saved agents it may delegate to. Each referenced agent stays pinned to the version resolved at that moment, so later edits to the helper's definition don't reach the coordinator.

Agents listed in `workflows.predefined_agents`, which background workflow programs can use, are pinned the same way. To use the improved helper, she updates the coordinator so that its list references the newer version. These lists belong to the `multiagent_20261001` type, which Amazon Bedrock doesn't offer.